Plant-care answers on a garden center's website come from a Claude API integration whose secret is linked to no account. While preparing the successor, the developer is tempted to give it the widest reach available, in case it's handy later.

The old secret is a legacy workspace key, which works in the workspace it was created in. When a personal or service account key replaces it, Claude Platform's guidance is to scope the new key to that same workspace, unless the integration needs more than one workspace.

A key scoped to one workspace works only there, and its requests can leave out the `anthropic-workspace-id` header. A key scoped to the organization works in several workspaces, so each Claude API request must name one in that header.

Since the website runs unattended, a service account key is the fitting type. The developer asks an organization admin to create it.